**Q: Our wrapper library adds the setting below to every Claude request so thinking stays off. It used to feel harmless. Is it still?**

```json
{"thinking": {"type": "disabled"}}
```

No, it has to be conditional. Some models reject `"disabled"` with a 400 error, and Claude Sonnet 5.5 is one of them. Look up `thinking.types.disabled.supported` in the model's `capabilities` object from the Models API first. A `false` value marks a model that returns the 400. A `true` value marks one that accepts the setting, which includes models with no thinking support at all.

Even with `true`, the API can refuse the request for a separate reason. One example is an effort level that the model doesn't allow while thinking is off.